Old "give the players an update" nudges pile up in the conversation list of a tabletop-campaign assistant that looks through rulebooks and session notes. Since each nudge mattered for only a moment, the developer considers filtering them out before every request.

They should stay where they are. On the Claude API these nudges are turn-scoped system messages (`"role": "system"`, `"clear_at": "next_user_message"`, beta `mid-conversation-system-clear-at-2026-08-21`), and their instruction already lapses when the next user message arrives. Leaving each one in `messages` keeps the prompt cache matching and keeps later thinking blocks valid.

Anthropic's Python example on `claude-opus-5-6` only ever appends. That includes Claude's own output, which is stored whole after each call:

```python
messages.append({"role": "assistant", "content": response.content})
```

Tool results and any reminder are added after it, and no entry is removed.